**Running the Claude Enterprise MCP tunnel stack from a private registry**

The MCP tunnel stack in Claude Enterprise can run from a registry that you operate. The move has three stages, and they happen in a fixed order.

1. **Verify.** Check the release at its public addresses before anything is copied.
2. **Copy.** Transfer the release by digest, using a tool that preserves the digest. `crane copy` is one such tool.
3. **Repoint.** Tell your deployment to pull the copies. How you do this depends on the deployment tool.

On Docker Compose, two variables in the `.env` file select the images: `PROXY_IMAGE` and `TUNNEL_CLIENT_IMAGE`. Set both to the copies in your registry.

On Helm, the change goes in the chart values in `values.yaml`. Name the Kubernetes Secret that pulls from your registry in the `imagePullSecrets` list. Then, under each of `gateway.image` and `tunnel.client.image`, give a value for `repository` alone. Leaving the other image fields unset lets the digests that ship with the chart apply to your copies. One case differs: if you built the images yourself to add a forward proxy's CA, set `digest` alongside `repository`.

Upgrades bring recurring work. Ahead of every upgrade, copy the new release's images into your registry. Teams that built images for a forward proxy have a further job at that moment, because an upgrade retains whatever digests they pinned. They rebuild on the new release first, repeating just the five steps that add the forward proxy's CA to the images, which include pinning the digests.